The Claude for Law School Clinics plugin (`legal-clinic` in Anthropic's claude-for-legal repository) tiers its citations according to where they came from. One retrieved through the legal research connectors CourtListener or Descrybe is tagged with its source and can be traced back. One drawn from the model's knowledge or from web search is tagged `[verify]` or `[verify-pinpoint]`, and it should be checked against a primary source before anyone relies on it. The README gives the aim of the tiering as making sure "your verification time goes where it matters."